`to_relative_coordinates(x, y, original_width, original_height, max_edge=1568, max_tokens=1568)` assumes a standard-resolution-tier Claude model unless told otherwise. This Python helper converts a pixel coordinate from the Claude API to values in [0, 1], using `resized_size` to recover the processed image's size. Override both defaults for a high-resolution-tier model, with `max_edge=2576` and `max_tokens=4784`; mismatched limits shift results without any error.

```python
import math


def count_image_tokens(width: int, height: int) -> int:
    return math.ceil(width / 28) * math.ceil(height / 28)


def resized_size(
    width: int,
    height: int,
    max_edge: int = 1568,
    max_tokens: int = 1568,
) -> tuple[int, int]:
    def fits(w: int, h: int) -> bool:
        return (
            math.ceil(w / 28) * 28 <= max_edge
            and math.ceil(h / 28) * 28 <= max_edge
            and count_image_tokens(w, h) <= max_tokens
        )

    if fits(width, height):
        return (width, height)
    if height > width:
        resized_h, resized_w = resized_size(height, width, max_edge, max_tokens)
        return (resized_w, resized_h)

    aspect_ratio = width / height
    lo, hi = 1, width
    while lo + 1 < hi:
        mid = (lo + hi) // 2
        if fits(mid, max(round(mid / aspect_ratio), 1)):
            lo = mid
        else:
            hi = mid
    return (lo, max(round(lo / aspect_ratio), 1))


def to_relative_coordinates(
    x: float,
    y: float,
    original_width: int,
    original_height: int,
    max_edge: int = 1568,
    max_tokens: int = 1568,
) -> tuple[float, float]:
    resized_w, resized_h = resized_size(
        original_width, original_height, max_edge, max_tokens
    )
    return (x / resized_w, y / resized_h)
```